`geometry_path` is a required enum in the header of the claude-for-manufacturing geometry estimate, with the values `C2`, `C1`, `B`, `A` and `none`. It is carried over from the intake form's own `geometry_path`, after any reclassification at step 7 of the `rfq-to-quote` skill. The value records the path that actually ran. A path B line (a drawing plus a prior part's model) that fell back is therefore recorded as `C2`, with origin `built_from_drawing`.